Paired `created_at` bounds on the Compliance API local session list (`GET /v1/compliance/apps/sessions/local`, Claude Enterprise sessions on users' machines) are validated for order. With a lower bound (`created_at.gte` or `created_at.gt`) and an upper bound (`created_at.lt` or `created_at.lte`) both present, the upper must fall after the lower; otherwise the response is 400 Bad Request. One combination tolerates identical timestamps: `created_at.gte` together with `created_at.lte`.